`sub` and `platform` are values in the workload authorization grants of a self-hosted Claude Managed Agents deployment, and a Keycloak realm's configuration depends on both. Each agent's user has an identity provider link with `sub` as its **User ID**, and a client profile limits `platform`. If either value changes, grants fail until the Keycloak administrator updates the links or the profile, so the deployment's operator should give notice before an upgrade.